**Other webhook providers I've used keep retrying for days. Same deal with Claude Managed Agents?**

No, the budget is much smaller. Anthropic makes at most three attempts per endpoint for each Managed Agents event, and waits between them using jittered exponential backoff of 5 to 120 seconds.

Some responses get no second try. One that triggers auto-disable, such as a `3xx` redirect, is never retried.

When the final attempt fails, the event is dropped. It is not queued for later, and nothing signals that it was lost. If your application has to notice every state change, pair the webhook with a job that lists or fetches the resources and corrects whatever the handler missed.